# Version and beta values sent when detaching a Claude Tag Bundle

The values `2026-10-21` and `experimental-claude-tag-2026-10-21` appear in the example request for detaching a Claude Tag Bundle from a Slack channel or workspace through the Claude API. The first is a string carried by the `anthropic-version` header. The second goes in `anthropic-beta`, a header typed as an array of AnthropicBeta values. The beta Detach Bundle endpoint marks each of these headers as optional.

```bash
-H 'anthropic-version: 2026-10-21' \
-H 'anthropic-beta: experimental-claude-tag-2026-10-21'
```